**How do I run the tests for the claude-code feature in anthropics/devcontainer-features?**

Use the dev container CLI, the command-line tool hosted at github.com/devcontainers/cli. The README of anthropics/devcontainer-features names it as the tool with which you can build and test the Dev Container Feature that installs the Claude Code CLI. The test command is:

```bash
# Test the feature
devcontainer features test -f claude-code .
```

Keep the trailing `.`, because it is part of the command. The subcommand here is the plural `features`, followed by `test`, and `-f claude-code` names the feature. The repository's automated tests for the feature are in its `test` directory.